Sofia's event ticketing platform issues short-lived access passes when users sign in. As she connects the platform to Claude, she starts sketching a reminder that tells organizers to reconnect whenever their pass runs out.

Token refresh addresses this case. When an MCP (Model Context Protocol) server uses OAuth 2.0, each user signs in with their own account, and Claude refreshes the access tokens when they expire. Claude does the refreshing, so a reconnect reminder isn't where her effort should go.

Her share of the work is on the server side. Claude has token refresh requirements for the server's token endpoint, and Sofia's endpoint must meet them. She should check it against those requirements as part of her OAuth review, since Claude's OAuth client differs from the generic MCP specification in a few places.